A settings change on Kubernetes can turn into an unplanned upgrade of self-hosted Claude Managed Agents if it is run from the wrong archive. Both the servers and the database can move to the newer release, with no backup taken first as an upgrade requires. Sticking to the installed release's archive avoids this. The cause is that each server Helm chart deploys the image belonging to its own release, unless your values set `image.tag` or `image.reference`.